To read partner code before building a browser or desktop agent on the beta toolsets of the Anthropic Python or TypeScript SDK, open one of three GitHub locations. The address https://github.com/e2b-dev/e2b-cookbook/tree/main/examples/anthropic-computer-use-orangehrm-js leads to the E2B example. At https://github.com/browserbase/claude-cua-toolset you find the Browserbase toolset. The path https://github.com/browser-use/browser-use/tree/main/examples/integrations/toolsets-for-claude holds the Browser Use quickstart.